# How to Write the Description for a Commit-Message Agent Skill

Suppose you are packaging instructions for writing Git commit messages as an Agent Skill on Claude Platform. The Skill's `SKILL.md` file begins with YAML frontmatter, and its `description` field is what makes the Skill discoverable. These steps produce that field.

1. **Picture the competition.** A Skill gets exactly one description, and Claude relies on it to pick the right Skill from potentially 100+ available ones.

2. **Discard the vague first draft.** Lines like `Processes data`, `Helps with documents` or `Does stuff with files` give Claude too little detail to determine when to select the Skill.

3. **State what the Skill does.** Be specific about the output and the method: "Generate descriptive commit messages by analyzing git diffs."

4. **State when to use it.** Name the requests and contexts that should trigger it, with their key terms: commit messages and staged changes.

5. **Join the two halves.**

```yaml
description: Generate descriptive commit messages by analyzing git diffs. Use when the user asks for help writing commit messages or reviewing staged changes.
```

6. **Move the procedure out.** Message templates and step-by-step rules are implementation details, so they belong in the rest of `SKILL.md`. The description only needs enough for the selection decision, and it is capped at 1,024 characters.

For a Skill built around a file format, the key terms in the trigger clause are file types and kinds of data:

```yaml
description: Analyze Excel spreadsheets, create pivot tables, generate charts. Use when analyzing Excel files, spreadsheets, tabular data, or .xlsx files.
```